**Lecture notes: just-in-time retrieval, applied to tools**

Context engineering includes a principle called just-in-time retrieval: information is brought into the model's context at the point where it is needed. The tool search tool on Claude Platform, supported on Claude 4.5 and later models, is one instance of that principle, and the information that it retrieves is tool definitions.

Consider the alternative first. An application can place every definition in the context window before the conversation starts. As the library grows, this approach fails in two ways. The definitions bloat the context, and Claude's accuracy in selecting the right tool declines. For libraries of hundreds or thousands of tools, tool search is the feature meant to replace up-front loading.

The cost of bloat is measurable. A typical multiserver setup connecting GitHub, Slack, Sentry, Grafana and Splunk can spend about 55k tokens on definitions before any work is done. A given request needs only 3–5 of those tools, and loading just these typically cuts the figure by over 85 percent.

Retrieval proceeds in stages:

1. The starting context is small. It contains the search tool plus any tools that were not deferred, that is, not marked `defer_loading: true`.
2. Claude issues a search when the task calls for a tool that it does not yet have.
3. The API performs the search and returns matches as `tool_reference` blocks. Five is the default maximum, and Claude can pass a `limit` in the search input to change it.
4. The API turns those references into full definitions automatically.
5. Claude chooses among the discovered tools and calls them.